Priya runs a small pottery studio and is building slides for an open evening. She wants them to feel like late afternoon light, warm and lively, and she would rather start from a ready-made look than pick colors from scratch. Anthropic's anthropics/skills repository on GitHub has a theme that fits her brief. Skills are folders of instructions, scripts and resources that Claude loads dynamically for specialized tasks, and one of them, theme-factory, includes a theme called Sunset Boulevard. Its definition is in the file `skills/theme-factory/themes/sunset-boulevard.md`. That file describes it as "a warm and vibrant theme inspired by golden hour sunsets, perfect for energetic and creative presentations." Priya's wish for evening warmth and energy matches that description closely, so Sunset Boulevard is the theme for her to look up.